Before a displacement play, in which a seller tries to replace a vendor that an account already uses, the seller needs a map of the incumbents. Draup names that task as one typical use of its Claude plugin. The other four it gives are prioritizing a territory, spotting why-now triggers (reasons to reach out now), finding the right decision makers and preparing for a meeting in minutes. The plugin is Draup for Sales.